**`set_mode(False)` queues an exit and sends nothing yet**

`set_mode(False)` makes no API request and adds nothing to the conversation. On the `ModeAgent` class in Anthropic's Python orchestration mode example for the Claude API, it sets `_exit_pending` so that `MODE_EXIT`, a mid-conversation system message ending default subagent fan-out (supported models and platforms only), rides along with the next user turn. The flag is set only when the mode was already announced. Passing the current value returns immediately, and `set_mode(True)` before that turn clears the flag.

```python
if mode_on == self.mode_on:
    return
if not mode_on:
    if self._mode_announced:
        self._exit_pending = True
else:
    self._exit_pending = False
self.mode_on = mode_on
```